**Getting into the full conversation of a background session**

When a one-line row isn't enough and you want to work directly in a Claude Code background session, highlight its row in agent view (the `claude agents` screen, a research preview) and hit `→` or `Enter`. The complete interactive conversation takes over the screen in place of the session list. To catch you up, Claude writes a brief recap covering the time you were gone. Claude Code calls this action attaching.